**Q: I lead R&D at a for-profit biotech company, and everyone on my team is a working scientist. We qualify for the Claude Team plan for scientists, right?**

Doing scientific work isn't enough, because the type of organization matters. The Claude Team plan for scientists isn't the right fit for for-profit companies, contract research organizations, or industry R&D teams. Eligibility to apply is for principal investigators or equivalent at accredited universities and nonprofit research institutes. For a company like yours, the options to look at are the standard Claude Team and Enterprise plans, which you can compare on the pricing page at claude.com/pricing.